Meeting notes from a Model Context Protocol (MCP) group must be published within 48 hours, and the agenda must be published ahead of time after being worked out with the group's participants. Someone also has to put regular meetings on the calendar and facilitate them. All of this falls to the group's Leads, known as Facilitators in Interest Groups. The duties cover Working Groups and Interest Groups alike and come from SEP-2149, the Final process proposal on MCP group governance created 2025-01-15.